Lacking the admin or owner role in the chosen Anthropic organization stops an end customer from linking a Claude Platform user profile. There are two ways forward. One is to change to another organization in which they are an admin or owner. The other is for someone who has that role in their organization to open your enrollment link. Anthropic's Verification Portal signals this situation with the message **Admin access needed**.